**Decision guide: what to do next when contributing to the Anthropic SDK for Rust**

These questions cover common situations for people working with the GitHub repository anthropics/anthropic-sdk-rust, home of the Anthropic SDK for Rust.

**Have you found a bug that you want to report?** Open a GitHub issue. The contributing guide asks a bug report to include five things: steps to reproduce, expected behavior, actual behavior, environment details, and relevant logs or error messages.

**Do you have a question?** The channel is the same. Open an issue on GitHub.

**Do you have a change to submit?** Use a pull request. Fork the repository, branch from `main`, and make the change in line with the code style guidelines. Add or update tests as appropriate, run the suite, and confirm that every test passes. The pull request should clearly describe what changed and why.

**Does the change affect public APIs or user-facing behavior?** If so, update the documentation before opening the pull request.

**Is this your first pull request?** Expect a prompt from the CLA bot. CLA stands for Contributor License Agreement (the file CLA.md), which must be signed before Anthropic can accept a contribution. Reply to the bot's comment to sign; a contributor does this only once.

**Are you contributing on behalf of an employer that may have rights in your contribution?** Then the employer should sign the Corporate CLA, arranged through opensource-cla@anthropic.com.